**Our support bot passes screenshots by URL. Could that explain `prefix_binding_mismatch` when my request comparison shows no edits?**

Yes, it could. That reason, reported in the Claude API's `input_transformations` array under the beta header `thinking-binding-controls-2026-08-01`, means that what preceded a thinking block isn't what the block recorded. When `system`, `tools`, and `messages` show no difference, there are three suspects:

- an image or document URL whose content changed
- an MCP server whose tool list changed
- a thinking block that was left out, moved, or put back

If you lack request logs to compare, resend the request with `thinking.block_binding.prefix_mismatch_behavior` set to `"error"`. The resulting 400 error can include a sentence saying what differs, although that sentence isn't always there.